Every month, an accountant at a film production company emails a developer the same question: which production's budget should pay for the Claude Enterprise usage? The developer answers from a hand-kept spreadsheet that matches claude.ai projects to budget codes.

Project tags, a beta feature for Claude Enterprise organizations, replace that spreadsheet. A project tag is a label that the organization puts on a claude.ai project, for example `cost_code` set to `CC-4410`. The labels use codes that the company already has, so nobody invents a second numbering scheme, and reports group Claude Enterprise usage and cost by project tag. The Admin API lets the company's own systems set the tags, which means the budgeting tool that holds each production's code can write it onto the matching project. Each request to these endpoints carries `ce-project-tags-2026-10-09` in the beta header.